`wrkspc_` is the prefix of every workspace ID in Claude Models on Google Cloud (Anthropic managed), as in `wrkspc_01AbCdEf23GhIj`. To look up yours, open the Claude Console and go to **Settings > Workspaces**. Not everyone has Console access: among the three predefined IAM roles, only `roles/claude.admin` on the project allows it. If you can't open the Claude Console yourself, ask a colleague who can to send you the ID.